A typo spotted in a prompt template minutes after submission is a good reason to halt a Claude Message Batch, the asynchronous job that runs many Messages API requests. From Java, the batch's ID, available as `batch.id()`, is all the call needs. The response is a batch object whose status prints as `canceling`, and the method that produces it is `cancel`:

```java
MessageBatch canceled = client.messages().batches().cancel(batch.id());
System.out.println(canceled.processingStatus());
```